The progress invariant in the Claude Code Migration Kit's translation kickoff prompt says that the count of translated files on disk must grow between polls. A worker that shows no growth for three minutes is treated as failed. Claude, as orchestrator, recovers that worker's output from the journal or from disk and reports the stall. The prompt, written in the human's voice, assigns the responsibility plainly: "Stalls are yours to heal, not mine to notice."